Priya runs IT at a design agency where two internal tools call Zoom: a scheduling app and a recording archiver. Whenever the archiver does its nightly sweep, the scheduler starts getting refused, and she wonders why one app affects the other when each has its own code.

The Zoom plugin in Anthropic's knowledge-work-plugins GitHub repository (`partner-built/zoom-plugin`) explains this. Its rest-api skill has a concept page called "Rate Limiting Strategy", which covers Zoom API rate limits by plan and category, along with strategies for handling them in production. The page states that the limits are per-account, meaning they are shared by all users and all apps on the account. Priya's two tools draw on one allowance, so she has to plan their combined traffic against the agency's plan limits rather than sizing each tool separately.